**Recovering from a failed setup and pushing edits**

If provisioning stops halfway, running it again continues from the point of failure, since every resource was logged in `claude-lock.json` as soon as it came into existence. The same re-run has a second use after a successful setup: changes made to the files describing the vault, the environment, the planner agent or the reviewer agent get applied. Both behaviors come from `ant apply`, which `./agents/setup.sh` runs in the road trip planner quickstart of Anthropic's `claude-quickstarts` repository.